A clinical pharmacist is asked which foods and drinks volunteers should stay away from around the time they take a study drug, and for how long. Example wording appears in Section 5.3 Lifestyle Considerations of the NIH-FDA Phase 2/3 clinical trial protocol template, part of the clinical-trial-protocol skill in Anthropic's anthropics/healthcare repository. It asks participants to refrain from red wine, Seville oranges, grapefruit or grapefruit juice. A bracketed optional addition covers pomelos, exotic citrus fruits, grapefruit hybrids or fruit juices. The restriction runs from "[X days]" before the start of the study intervention until after the final dose, so the pharmacist has to supply the number of days. Because this is example text, it is a guide to customize for the trial, or to delete if it doesn't fit.